At a bicycle retailer, the order system shows more sales than the ad dashboards report. The analyst who noticed the gap thinks some purchases are going unrecorded somewhere between the website's tags and the ad platforms.

This is a question of conversion tracking, the setup that records when a visitor completes a sale. According to its listing in the Claude marketplace, the Opus Growth plugin catches uncounted sales by checking conversion tracking across four services together: Google Ads, Meta Ads, GA4 (Google Analytics 4) and Google Tag Manager. The analyst could ask Opus Growth in chat to check the retailer's conversion tracking, and the check would take in those four services as a group.